Performance in educational contexts decided which AI model would run most features of a university teaching assistant product. Several models were evaluated, and Claude was chosen for the majority of those features. The company was Pensive, whose co-founder Yoonseok Yang described Claude as "consistently the most accurate and reliable model in quality and cost." That assessment is Yang's own, given in Anthropic's case study, which mentions Pensive's use of Claude 3.5 Sonnet and Claude 3.7 Sonnet.